To send "Hello!" to the model `global.anthropic.claude-sonnet-5-6` through AWS Bedrock, a TypeScript or JavaScript program supplies the model ID, a list holding one message with the role `user`, and a `max_tokens` value such as 1024. Provided that AWS credentials are configured for the AWS Node SDK, this code does it:

```js
import { AnthropicBedrock } from '@anthropic-ai/bedrock-sdk';

const client = new AnthropicBedrock();

async function main() {
  const message = await client.messages.create({
    model: 'global.anthropic.claude-sonnet-5-6',
    messages: [{ role: 'user', content: 'Hello!' }],
    max_tokens: 1024,
  });
  console.log(message);
}

main();
```

The method carrying the request is `messages.create` on the `AnthropicBedrock` client of the Anthropic SDK for AWS Bedrock.